A buyer's request reaches a job shop with the steel grade unclear, and the account manager expects no reply for days. She worries that it will sit untouched.

The `customer-inquiry-intake` skill in Anthropic's Claude for Manufacturing plugin never waits for the customer. Its bid/no-bid recommendation runs immediately on what is known, because most requests for quote (RFQs) arrive with at least one gap, and an inquiry left unscored for a week is the kind that joins the unbid book of requests never quoted.

While questions are open, the recommendation is provisional and names which unanswered questions would change it. The skill's example:

> "Provisional bid. If the material is 4140 rather than 4130 this becomes a no-bid — we have never held this tolerance in 4140 on this process."

That sentence tells the estimator which answer to chase.